first-week-plan is an example of a Claude skill, a saved set of task instructions, made from an existing conversation. In the chat that produced a good plan, ask Claude to turn the request into a skill by that name, and save it when Claude finishes. Test it once: open a new chat in the project, type /first-week-plan with the same details, and compare the two plans. For each later hire, replace the manager's notes in the project before running it. If skills are off for you, keep the first message and reuse that.